# Questions and answers: auditing what one agent is deployed to do

*Which Claude API call shows an agent's deployments?*

Use List Deployments, `GET /v1/deployments`, from the Managed Agents beta. It returns deployments as a paginated list, and its example requests include the header `anthropic-beta: managed-agents-2026-04-01`.

*Can the list be restricted to the agent being audited?*

Yes. The optional `agent_id` query parameter takes the agent's ID as a string:

```bash
curl 'https://api.anthropic.com/v1/deployments?agent_id=agent_011CZkYpogX7uDKUyvBTophP' \
    -H 'anthropic-version: 2026-10-21' \
    -H 'anthropic-beta: managed-agents-2026-04-01' \
    -H "Authorization: Bearer $ANTHROPIC_API_KEY"
```

*Where is the instruction that the deployment holds?*

Look in `initial_events`. The example deployment, named "Daily order report", has a single event of type `user.message` there, and its text is "Compile yesterday's orders into report.md." The deployment's `description` reads "Compiles yesterday's orders into a report every weekday morning."

*How is the budget shown?*

The example deployment reports it like this:

```json
{
  "max_list_cost": {
    "amount": "2500",
    "currency": "USD"
  },
  "type": "limit"
}
```

*Does "2500" mean $2,500?*

No. A Managed Agents budget amount is expressed in cents, so this limit is $25, just as `"500"` would be $5. The value is also a string, so an audit script has to convert it to a number before dividing by 100.

*Will one request always show everything for the agent?*

Not necessarily, since results are paginated. More deployments remain whenever the `next_page` cursor in the response is not null.